`variants[].compare_at_price` is the only Shopify field that can back a "was X, now Y" claim in the social-content-engine skill of Anthropic's small-business plugin. Claude may use that wording only when two conditions hold: `compare_at_price` exists, and it is higher than `price`. The skill adds a further prohibition, telling Claude never to compute a discount percentage that Shopify did not imply.